**Q: Once I deny a connector request in the beta Claude API, members are automatically stopped from asking for that connector again, aren't they?**

Only if you deny it with `block`. The Deny Connector Request endpoint in the beta Claude API denies the organization's Connector Request for one directory connector:

```
POST /v1/organizations/connector_requests/{directory_connector_id}/deny
```

Every member waiting on that directory connector is denied by the call. Blocking is an addition to the denial: with `block`, the connector is also blocked, so that members can no longer ask for it. If your goal is to turn down the waiting members and also stop future requests for the connector, send the denial with `block`.